`ccr_agent_proxy_credential_deleted` is the Compliance API activity recorded when a Claude Code agent proxy credential is deleted. It means that the credential's secret material was removed and can no longer be sent to any host. `credential_id` names the deleted credential, and `profile_id` names the agent proxy profile it belonged to, so the deletion can be correlated with that profile's other audit events after the credential row no longer exists. Abridged:

```json
{
  "type": "ccr_agent_proxy_credential_deleted",
  "credential_id": "apc_01HX...",
  "profile_id": "capp_01HX..."
}
```